Someone who works with AI systems effectively, efficiently, ethically, and safely has the ability that Anthropic's framework calls AI Fluency. Getting a useful result is only part of it, since ethics and safety stand in the definition alongside effectiveness and efficiency. The model built around this ability is the AI Fluency Framework, which Claude Academy teaches in the course AI Fluency for Creative Work.